# Worked example: from one message to a batch on the Claude API

Suppose a developer wants a caption for each photo in a collection, using the endpoints in the Claude API beta reference. The plan is to test one request and then submit the rest together.

The first task is choosing a model. One call lists the available models, and a second gets a specific model by its ID:

```
GET /v1/models
GET /v1/models/{model_id}
```

Next comes a trial. The developer writes a structured list of input messages, which may hold text and/or image content, and checks its size with `POST /v1/messages/count_tokens`, the endpoint that counts the tokens in a Message. Sending the list to `POST /v1/messages` has the model generate the next message in the conversation, which here is the caption.

With the trial done, the remaining photos go out as a Message Batch, meaning a batch of Message creation requests sent to `POST /v1/messages/batches`. Later, the developer looks the batch up with `GET /v1/messages/batches`. That call lists all Message Batches within the Workspace and puts the most recently created first.

The captions arrive through the results endpoint, which streams them as a `.jsonl` file:

```
GET /v1/messages/batches/{message_batch_id}/results
```

After saving the file, the developer removes the batch with `DELETE /v1/messages/batches/{message_batch_id}`.